The `mcp_authentication_failed_error` type on a `session.error` event means that a Claude Managed Agents (beta) session could not authenticate with a Model Context Protocol (MCP) server. It has three causes. The server rejected the credential from the attached vault, which is the collection of credentials passed to the session. The server demanded authentication and no matching credential was configured. Or an OAuth token refresh failed.